**Changing a tool's data source without changing the agent**

To move an agent from mock data to a live service while its behavior stays the same, leave the tool's name, description and input schema alone and rewrite only the code inside the function. A body that began with the first line below can issue an HTTP request instead, and only the origin of the data differs:

```python
kb = _load("knowledge_base.json")   # mock body: static JSON
resp = await client.get(...)        # real body: HTTP call
```

This works because those three unchanged items form the fixed contract of a Claude Agent SDK `@tool` function in Python, and the implementation behind them is hidden from the model.